A neighborhood tool-lending site lets members log in with Claude. Approval completes and tokens come back, but nothing in the response says who the member is. The developer had asked only for `email`.

The fix is in `scope`, a required parameter of the authorization request for signing in with Claude (in beta). It takes one or more sign-in scopes, and it has to include `openid` for the app to get an ID token, the token that identifies the person. The `email` scope itself depends on `openid`. The value to send for `scope` is:

```
openid email
```

Where the parameter travels depends on the request style. In a standard authorization request, `scope` and the other authorization parameters go in the query string. In a pushed authorization request, they go in the request body.